**The `examples/gateway/aws` directory in anthropics/claude-code**

`examples/gateway/aws` is a directory in the anthropics/claude-code GitHub repository. It holds reference deployment artifacts for running Claude apps gateway on AWS, with Amazon Bedrock as the gateway's upstream. Its README describes the files as "a working example rather than a supported production deployment" and tells users: "Adapt them to your own environment." The directory includes `setup.sh`, a `Dockerfile`, `gateway.yaml.example` and a `terraform/` directory.